# Design note: a default mode or a ban on auto mode in Claude Code

**Context.** Our developers run Claude Code on Microsoft Foundry. Auto mode, the permission mode in which a classifier model reviews Claude's actions so that routine prompts disappear, is available to them. We want people to approve edits and commands themselves, and two settings could move us toward that.

**Option A: change the starting mode.** On Foundry, as on Amazon Bedrock, Google Cloud's Agent Platform, and Claude apps gateway sessions, `permissions.defaultMode` makes interactive terminal and VS Code sessions start in a mode other than auto. A VS Code user can also select a mode from the extension's mode indicator. This option controls where a session begins, and a running session's mode can still be changed at any time.

**Option B: remove auto mode.** An administrator puts this in managed settings:

```json
{
  "permissions": {
    "disableAutoMode": "disable"
  }
}
```

The value `"disable"` has three effects:

- `auto` no longer appears when a developer cycles modes with `Shift+Tab`.
- Launching with `--permission-mode auto` produces a session in Manual mode.
- A session that is in auto mode at that moment drops out of it once the setting arrives from an admin-deployed source, and it displays `auto mode disabled by settings`.

**Version caveat.** The third effect depends on Claude Code v2.1.251 or later. Before that version, a running session kept auto mode until it ended.

**Decision.** We chose option B, because the goal is to prevent auto mode and not only to start elsewhere. The rollout message will quote `auto mode disabled by settings` so that developers recognize it when it appears mid-session.